A supervising attorney oversees a clinic that takes both consumer debt cases and domestic violence matters. She asks whether one set of ground rules for AI use can cover both dockets.

The `cold-start-interview` skill in the `legal-clinic` plugin, from Anthropic's claude-for-legal repository, has her look at each practice area. According to the skill, immigration, criminal defense, domestic violence, family and some civil rights matters carry heightened confidentiality and security expectations beyond the baseline. It names three reasons: adversary exposure risk, subpoena risk and safety risk for survivors.

During setup she confirms whether any of her practice areas requires additional safeguards. The skill's examples are limiting which facts are put into sessions, additional redaction, or not using the plugin for a given case type at all. Her domestic violence docket is on the skill's list, so Claude captures her answer on whether those matters need such measures.